Amara keeps a browser tab open on a colleague's pull request and refreshes it between meetings, because her release depends on the checks passing. She would prefer to hear about it only if something breaks.

Claude Tag can take over the watching. Claude can follow a pull request, whoever opened it, so it doesn't matter that this one came from a colleague and not from Claude. It posts each CI result in the thread. Amara can also narrow when she is pulled in by asking Claude to tag her only when a check fails. Her message might read: "Follow this pull request, post each CI result here, and tag me only when a check fails." The results then collect in the thread for the team.